Two before-and-after cost comparisons are how Anthropic and AWS plan to show customers ways to optimize the cost of Claude on AWS. One looks at the admin side of Claude products running on Amazon Bedrock, and the other addresses people building on the Claude API. Together the pair forms the structure of a technical webinar set for October 21, 2026, called "Tokenomics on AWS: Control and optimize your Claude spend."